**A trust prompt in place of an exit**

In a folder that had not yet been trusted, one Claude Code command used to exit. Version 2.1.284 replaced that exit with a question: the user is asked for workspace trust directly on the terminal. The change is limited to folders the user has not trusted so far, and the command it affects is this one:

```
claude remote-control
```